A revenue operations manager keeps her team's call records in Gong, and the recruiters down the hall use Otter. If Claude starts transcribing meetings, she wants those transcripts to reach the tools people already open.

Anthropic addressed this in its November 12, 2026 announcement of Claude Meetings, the beta feature that lets Claude join video calls. It said it was working with partners like Gong, Attention, Granola, Fireflies.ai, Otter and Plaud, so that users would soon be able to send a meeting's transcript to the tools their team already uses. At that date this was described as coming. The transcript itself was kept on the meeting's page in claude.ai, with the notes and anything Claude built.